A property manager holds tenant association meetings through a portal that his nephew is coding. He wants three buttons: one for a tenant to step out, one to finish the session, and one to lock the door once discussion has begun. The portal uses the Zoom Meeting SDK Web Client View, which is controlled by calls on the global `ZoomMtg` object.

The Client View skill in the Zoom plugin for Claude shows a method for each button:

```javascript
// Leave meeting
ZoomMtg.leaveMeeting({});

// End meeting (host only)
ZoomMtg.endMeeting({});

// Lock meeting
ZoomMtg.lockMeeting({ lock: true });
```

`leaveMeeting({})` leaves the meeting and suits the tenant's button. `endMeeting({})` ends the meeting and is host only, so that button belongs on the screen of whoever is hosting. `lockMeeting` locks the meeting when it is called with `lock: true`.